Hours of work delivered in minutes, by Claude acting as a collaborative partner: Anthropic set out that vision in early 2025. The company described two ways of pursuing it, namely widening the context available to Claude and broadening the types of output Claude can produce. On April 15, 2025 it tied two new launches in the Claude apps to this goal, the Research feature and the Google Workspace integration for email, calendar and documents.